**Q: Linux, bash. How do I pass an env var to Claude Code?**

Export it first, then start Claude Code from the same shell. The syntax is the same on macOS, Linux and WSL:

```bash
export API_TIMEOUT_MS="1200000"
claude
```

The order matters, since the variable has to be set before `claude` launches. An `export` typed at the prompt lasts only for that terminal session. To have the value in every session, add the same `export` line to `~/.bashrc`. If you use zsh, the line goes in `~/.zshrc`, and for another shell it goes in that shell's profile file.